**Looking for the documents Claude drafted inside a conversation**

*Our Claude Enterprise users have Claude write structured documents in their chats. I assumed those would be nested in each row from the Compliance API's `GET /v1/compliance/apps/chats`, but I see none.*

Those documents are called inline artifacts, and List chats never includes them because it returns metadata only. The same is true of the chat content and attached files. Collect the IDs from the list, then call Get chat messages once per chat:

```bash
curl --fail-with-body -sS \
  "https://api.anthropic.com/v1/compliance/apps/chats/claude_chat_01H5CWunD7RpVJ5bHa8RCkja/messages" \
  -H "x-api-key: $ANTHROPIC_COMPLIANCE_ACCESS_KEY" \
  -H "anthropic-version: 2026-10-21"
```

Swap in each chat's own ID. The path pattern is `/v1/compliance/apps/chats/{chat_id}/messages`, and the Compliance Access Key needs the `read:compliance_user_data` scope.